`allowed_domains` and `url_sources` both shrink the set of URLs that the Claude Platform web fetch tool can retrieve, in different ways. `allowed_domains` restricts fetches to known safe domains. `url_sources` can stop client-side tool results from counting as a source of fetchable URLs; such results are otherwise one of the places where a URL may appear before Claude fetches it. Both parameters are worth considering if data exfiltration is a concern.